**"Delete everything with that session's label"**

During an incident at a sheet-music transcription service, a teammate proposes wiping every Kubernetes object tied to the bad session. The service runs self-hosted Claude Managed Agents, and the half-finished scores are in `/workspace`.

That sweep would take the scores with it. The `/workspace` volume goes with the `sandbox` object on GKE, and with the `sandboxclaim` and `sandbox` objects on other Kubernetes. After pausing the session's own agent, leave those objects in place and delete just the pod, where `SANDBOX` holds the sandbox's name and `POD` the pod's name from the sandbox's `agents.x-k8s.io/pod-name` annotation:

```bash
kubectl -n cma delete pod "${POD:-${SANDBOX:?}}" --grace-period=1
```

Any pod of the session that shows `Terminating` must be stopped too, since its code can keep running. Files are less safe in that case: `/workspace` can go with such a pod, so decide beforehand whether to copy the session's files.